**Page branch (Webflow)**

A page branch in Webflow is a private copy of a page. According to the Webflow listing on the Claude marketplace, a user can point an agent at a page branch, and the live site then stays untouched while work is under way. The agent reaches the site through Webflow MCP, which connects Claude directly to Webflow, the visual platform for building and running websites.